Veterinary clinics rarely think of their software as financial, and the developer of one clinic's Claude scheduling agent assumed no money-related prompting was needed. The agent never charges anyone. It does, however, read client files that include card numbers kept for deposits, and it writes notes that receptionists see.

Anthropic publishes a system prompt block titled "Payments, account numbers, and financial records," and it fits this agent. The recommendation covers any Claude agent that deals with payments, account numbers, or figures that other people depend on. It also extends to agents with no payment duties, because the block's opening three sentences, about how full account, card and ID numbers are copied, apply wherever customer records are handled.

The developer should add the block to the system prompt word for word, without paraphrasing. Only an agent that is meant to send payments drops anything from it: two specific sentences about initiating and releasing payments.